# Security review: an MCP server and host using the Tasks extension

This review checks a proposed design against the security rules of the Model Context Protocol (MCP) Tasks extension, `io.modelcontextprotocol/tasks`, as accepted in SEP-2663 (created 2026-04-27). A task is asynchronous work that a server starts in response to `tools/call` and identifies by a task ID.

**Proposal: number tasks 1, 2, 3 and look up stored state by that number.** Rejected. A server MAY use task IDs as bearer tokens for its stored state, and servers MUST generate IDs with sufficient entropy that no third party can guess or enumerate them. A counter is trivially enumerable.

**Proposal: check permissions when the task is created and skip checks afterward.** Rejected. Authentication and authorization MUST run on every task-related request, which covers `tasks/get`, `tasks/update` and `tasks/cancel`, to confirm that the client may access that task. Unguessable IDs do not remove this obligation.

**Proposal: let the host relax its handling of `inputRequests` because they come from a task already under way.** Rejected. `inputRequests` carry elicitation and sampling payloads from the server, through the client, to the user or model. Hosts MUST hold them to the trust model used for standard elicitation and sampling requests. Arriving inside a task earns a payload no extra trust.

**Proposal: ship without a `tasks/list` method.** Accepted. The extension has no such method, which keeps a server from accidentally revealing one caller's tasks to another. Under the `2025-11-25` tasks specification, a badly scoped list could expose unrelated task IDs.

SEP-2663 is a Final, historical record; the current MCP specification carries the authoritative requirements.